**Migrating to client-side retries: drop the request-level fallback parameter**

A developer who adds automatic client-side refusal retries to a Claude SDK client may find that existing calls now fail locally, with no request ever leaving the application. This happens when those calls still name fallback models on the request itself. The beta client-side refusal fallback middleware raises an SDK error for any request it handles that sets `fallbacks`. Removing that parameter and configuring the middleware's fallback list avoids the error.